Freezing the leaderboard for a prize ceremony takes one click on Close window in the `/admin` panel. Its counterpart, Open window, starts the competition once the host has chosen a duration, and nothing scored outside the open window counts. Before anyone has scored, the projector shows the join QR code and steps through the cast view, served at `EVENT_URL/`, the root of the event server. These are the day-of-event actions for a host of Agent Battle, the Minecraft workshop in anthropics/cwc-workshops.